**Support runbook: "Our organization is no longer linked to your app"**

Use this runbook when a customer of a Claude Platform OAuth app (a Beta Service, so behavior can change) reports that their link has stopped working. The link in question is a connection, the record joining the customer's Claude organization to the user profile that your organization keeps for them.

**Step 1. Find someone who can see the status.** The User profiles page in the Claude Console labels each profile **Linked**, **Unlinked** or **Not linked**, but these labels and the **Unlink** action appear only for members holding the Admin role. An agent without that role who sees no label has learned nothing about the customer. A label of **Linked** says that an active connection exists.

**Step 2. If the label is Unlinked, have the back end fetch the profile.** The response from `GET /v1/user_profiles/{id}` reports this state as `disconnected` in `connection_status.type` and adds two fields. The time at which the last connection ended is in `last_revoked_at`, and the cause is in `last_revoked_reason.type`.

**Step 3. Route the ticket by cause.** Either party can end a connection, so check the reason before replying.

- `revoked_by_admin`: the action came from the customer's side. A member of their organization with the Admin or Billing role unlinked your app. Give the customer the timestamp and suggest that they ask those colleagues.
- `revoked_by_app_owner`: the action came from your side, either from your organization or from your back end. Look for an internal action near the timestamp.
- Any other value: escalate it with the raw string. Anthropic gives the two reasons above as examples, so the list isn't closed.

The word "admin" in `revoked_by_admin` refers to the customer's organization and also covers its Billing role. It doesn't point to an Admin in your own organization.